**Design note: where deny rules belong in Claude apps gateway policies**

*Context.* The `managed` block in `gateway.yaml` assigns managed settings by identity provider group or email domain. Some restrictions should reach every developer and others only certain roles.

*Decision.* Organization-wide deny rules go in the `match: {}` catch-all policy, listed last. Role-specific denials go in the role's own policy.

*Reasoning.* A group policy matches only users whose token carries that group, so a rule placed there misses everyone else. The catch-all matches every authenticated user and serves as the base under the other policies. Deny-lists take the union of base and policy, so a role policy adds to the base's entries and keeps them. The keys that merge this way are:

* `permissions.deny` and `permissions.ask`
* `disabledMcpjsonServers` and `deniedMcpServers`
* `blockedMarketplaces` and `deniedModels`
* the `hooks` event-type arrays

*Rejected: no catch-all.* An authenticated user who matches no policy falls back to the gateway's defaults, which are every model in the catalog and no managed settings. A final `match: {}` guarantees a default policy.

*Rejected: one small policy per restriction, stacked by group.* The union runs between the base and the selected policy. By default the gateway evaluates policies in order and selects the first match only. Someone in two role groups receives the first policy, and the second policy's deny rules never apply.

*Open option.* Stacking works if the gateway applies every matching policy:

```yaml
managed:
  policy_mode: layered
```

The key sits beside `policies` and needs Claude Code v2.1.316 or later on every gateway replica.